**Decision guide: block a request or audit it later in Claude Enterprise?**

Start from the outcome that your Claude Enterprise organization needs, then pick between Inference hooks and the Compliance API.

**The request must be stopped before the model sees it.** Choose Inference hooks. This feature routes governed requests, which are the inference requests behind a user's conversation or session, to your AI security server, an HTTPS service run by you or your security vendor. Every governed request receives an allow or deny verdict in real time, and a denied request never reaches the model. Files that a file check covers get the same real-time treatment. File checks are in beta and apply to only some uploads on claude.ai.

**You need to review what already happened.** Choose the Compliance API. It exists for audit and export, and it can retrieve these kinds of data:

- activity
- chats
- files
- projects
- session transcripts
- users

**You need both outcomes.** The two features cover different moments, so assign each its own job: Inference hooks for the decision ahead of the model, and the Compliance API for the audit that follows.

| Question | Feature |
| --- | --- |
| Can this prompt proceed to the model? | Inference hooks |
| Can this covered upload be stored? | Inference hooks file checks (beta) |
| Which chats and projects can be exported for an audit? | Compliance API |

If your plan involves changing a prompt, note that Inference hooks verdicts are limited to allow or deny. Rewriting or redacting a prompt is not supported.